**Where do credentials for an MCP server live in Claude Managed Agents? New to this, and the agent's server entry only seems to have a name and a URL.**

That is how it should look. In Managed Agents, the agent declares the MCP server with no authentication at all. Credentials go in a vault, which is a separate object that stores them. The session then attaches the vault, or several vaults, containing credentials for those MCP server URLs.

So the work splits three ways: the agent names the server and its URL, the vault holds the credential, and the session brings the vault along. In the Claude PHP SDK, the last step is the `vaultIDs` argument:

```php
$session = $client->beta->sessions->create(
    agent: $agent->id,
    environmentID: $environment->id,
    asyncTools: ['type' => 'enabled'],
    vaultIDs: [$vault->id],
);
```